An organization in the Evaluation usage tier on Claude Platform that wants quicker output from Claude Opus 5.5 has one step to take: move to the Start, Build or Scale tier. It doesn't have to apply for access, and the same holds for Claude Mythos 5.2 and Claude Fable 5.2. What makes this work is the default fast mode rate limit, which these models have in those three tiers.